Once the Claude Messages API is holding a conversation in a message thread (beta header `message-threads-2026-08-12`), a follow-up turn needs little: whatever messages came after the most recent response, and a pointer to that response. The system prompt and tools stay as the create request set them, so `system` and `tools` are left out. The pointer moves forward every turn to the newest response `id`. Such a turn is a continue request, marked by this field:

```json
"thread": {"type": "continue", "previous_message_id": "<previous id>"}
```